At a small translation agency, Hana runs a tool that sends documents to the Claude API with a fixed set of style instructions. During the morning rush the savings from reusing those instructions appear reliably. After lunch, when jobs arrive twenty minutes apart, they vanish.

The pattern comes from the lifetime of the Claude API's prompt cache, the store that holds repeated content between requests. By default, cached content lives for 5 minutes. Each use of the content restarts that window, and the refresh costs nothing extra, so a steady stream of morning jobs keeps the cache alive. A twenty-minute pause outlasts it, and the next request writes to the cache again.

For gaps like Hana's afternoon ones, prompt caching offers a 1-hour cache duration. It is opt-in and carries an additional cost, which she would weigh against how often her slower traffic reuses the instructions.